Two separate jobs for the same bracket show the same hours per piece, matching down to the second decimal place. The machining cell lead is ready to tell his manager that the crew has become remarkably consistent.

The data-consolidate skill in the Claude for Manufacturing plugin reads that agreement differently. When two work orders agree to the hundredth of an hour per piece, the skill says, "that is the backflush check, not a good week." The backflush check is one of the skill's tests on routing and actuals data, described in its reference file `reference/join-keys.md`.

The skill tells Claude to flag the rows `probable_standard` and show why. Its data quality report lists each `probable_standard` row with the arithmetic that set the flag, and the number of flagged actuals rows is counted in code. The cell lead can check that arithmetic before reporting anything.